A model that doesn't require data retention gets the same treatment as one that does when both are called from the same enabled Claude Platform workspace. Meanwhile, a neighboring workspace, whether on **Legacy ZDR** (Zero Data Retention) or something else, is untouched. Both behaviors follow from the workspace being the unit of Enterprise Frontier Safeguards (EFS), the beta offering that is turned on workspace by workspace and then applies to all models and requests there.